**Q: How do I stop my Claude Managed Agents lead from making up its own helpers? I only want it using the specialists I wrote.**

Those made-up helpers are inline agents: unsaved agents defined when work is handed out. With the `multiagent_20261001` type they are enabled by default, both for direct delegation (`subagents`) and for background programs that run many agents (`workflows`). Switch them off with this setting:

```json
"inline_agents": { "type": "disabled" }
```

Place it under `subagents`, under `workflows`, or under each. To restrict the agent completely to the ones you list, set it in both places, and make sure each of those settings has at least one entry in `predefined_agents`. Managed Agents is in beta, and this type is not available on Amazon Bedrock.